Someone with only an individual account on Claude Platform cannot submit this application. The person applying needs a sign-in that uses a work email on the company's domain, along with Organization Admin rights in the applying organization and in each organization already linked to it in Anthropic's Verification Portal. With those in place, they have the access needed to apply for the beta Enterprise Frontier Safeguards (EFS) program.